**Q: Is there a concrete case from the Claude Code team of one artifact lasting and another being dropped?**

Kevin Martin's article "How the Claude Code team uses Artifacts," dated December 16, 2026, opens with two artifacts from a single day in October. The team created and shared a "Project Tracker" artifact holding its overarching goals, milestones, owners, and rules. That same day it asked Claude for a meeting brief to help prepare for the project's first phase. At the time of writing, the team had not opened the brief since the meeting, while it kept updating and referencing the tracker, which the article calls "a living source of truth."